**Getting one complete message out of a streamed thread reply**

Streaming gives you a reply piece by piece, yet code that stores results usually wants the assembled message. For Claude message threads (beta, header `message-threads-2026-08-12`), the Ruby, TypeScript and Python helpers provide it on the stream. Ruby developers read `stream.accumulated_message`, TypeScript developers call `stream.finalMessage()`, and Python developers call `stream.get_final_message()`. In each case, the stream was opened with `thread.stream(...)`.

```python
with thread.stream(...) as stream:
    message = stream.get_final_message()
```